If your validator is loaded with Open Cybersecurity Schema Framework (OCSF) 1.7.0 or 1.9.0, review the attributes that you map from Anthropic Compliance API Security posture activities before trusting them. The mapping copies an activity's `id` to `metadata.uid`, yet under 1.7.0 that attribute identifies the OCSF event itself, and `metadata.original_event_uid` is where the originating identifier lives. It also writes a `system_actor`'s `actor.service` to `actor.app_name`, which 1.9.0 deprecates in favor of `actor.application`. The same check applies to any version other than the one the mapping was built on, OCSF 1.6.0.